Picture a change that appears to trim the wait on a Claude API workload, but by less than the measurement noise. Another change scores so near the quality bar that noise could place it on either side. A measured latency search neither accepts nor rejects these on one measurement. Where the point estimate, meaning the single measured value, looks favorable, the change remains a candidate. The status given to both examples is "can't tell".